**New to Claude Code here. People keep saying hooks "enforce" rules and CLAUDE.md doesn't. What does a hook actually do differently?**

The difference is whether the rule depends on Claude choosing to follow it. A pre-tool-use hook is code that Claude Code runs before Claude takes an action, and that code can block the action from happening. A line in CLAUDE.md, the instructions file Claude reads at launch, is only guidance that Claude is asked to respect.

Take a ban on pushing to the main branch. Written in CLAUDE.md, the ban is a polite request that Claude follows most of the time. Built as a pre-tool-use hook, it holds even when Claude does try to push to main, because the hook stops the push. That ability to block is what makes a hook real enforcement.